An engineering manager, Gabriel, has a whiteboard of chores he might hand to Claude Code to run while nobody is watching: labeling new issues each weeknight, checking each production deploy, and "rethinking the onboarding flow." He needs a way to pick.

Cloud scheduled tasks in Claude Code, saved prompts with repositories and connectors that run automatically in the cloud, are suited to work that is unattended, repeatable, and tied to a clear outcome. Gabriel can test each chore against those three qualities. Issue labeling passes: it recurs, needs nobody present, and ends in a groomed queue. Deploy checking passes too, ending in a go or no-go message. Rethinking onboarding is neither repeatable nor tied to a clear outcome, so it is a weaker match. The feature, formerly routines, is in research preview.